**Protecting both confidential and public MCP clients**

Securing only confidential clients, or only public clients, is not enough for a server that issues access tokens in Model Context Protocol (MCP) authorization. Appropriate security measures have to cover the two OAuth client types alike. This is part of a MUST-level rule in specification version 2026-07-28, which names the standard that every MCP authorization server is required to implement: OAuth 2.1.